"Migrating from the OpenAI Agents SDK" is a Claude Cookbook recipe by Preston Tuggle, dated March 2026. It shows how to port an app written with the OpenAI Agents SDK to the Claude Agent SDK. The recipe maps each primitive (tools, guardrails, sessions, and handoffs) and carries out the whole mapping through a single example, an expense-approval agent. Its tags are Claude Agent SDK and Agent Patterns.